The team behind a language-tutoring app plans to try its own encryption key on the production Claude workspace for a week, then take it off if it proves inconvenient.

That plan fails, because attaching is permanent. With customer-managed encryption keys (CMEK), where the key stays in your key management service and Claude keeps a record pointing to it, attaching the key to a Claude Platform workspace can't be undone. The key can't be removed or replaced. Adding a key to an organization on Claude Enterprise is equally final.

The scope matters too: the key protects data written after it takes effect. A better trial on Claude Platform is to create a new workspace, attach the key there, and send the tutoring app's test traffic to it, leaving the production workspace untouched until the team is ready to commit.